Which control decides whether Claude Desktop updates itself on macOS or Windows depends on how the app starts and on its version. From version 1.25927.0, a start with a signed-in user and a reachable Claude for Government service defers to the Config page's **Block automatic updates** setting, while any other start (after sign-out, for instance) defers to the device profile. On older versions the profile wins at every launch, signed-in users included, until an administrator deletes the key, and the Config page setting by itself is unreliable for stopping updates. The profile key in question is `disableAutoUpdates`.